A user of Anthropic's claude-for-legal plugins may decide that a community skill should be removed entirely and not merely switched off. Requests like "remove this skill" or "uninstall [skill]" signal that intent. For community skills that came in through the Legal Builder Hub, the plugin that finds and installs them, this job falls to the hub's `uninstall` skill (`/uninstall`), which expects the skill's name as its argument.